**Claude Desktop banner** is a Claude for Government setting under Appearance on the **Config** page. It shows a persistent banner at the top of Claude Desktop and is off by default. The banner is separate from the system-use notification shown at sign-in. That notification is fixed text and cannot be edited.